Making a vendor disclose its EU AI Act, FTC §5 and state AI law exposure is one AI/ML training rights position open to a contracts team. Another is an opt-out reaching every AI use and lasting through renewals and terms-of-service updates. A third is customer ownership of outputs, as opposed to letting the vendor keep outputs as training examples. All three are options that the commercial-legal plugin's cold-start interview, in Anthropic's claude-for-legal repository, puts to the user.